**Q: Need full transcripts of Claude Code and Cowork sessions. What does Anthropic recommend?**

The Claude Compliance API. Ask it for a session and it returns the per-session transcript that Anthropic has retained, and it works with the Compliance Access Key you already have. A Compliance Access Key is the credential with scoped permissions, and session transcripts require one. These content endpoints serve Claude Enterprise data only.

The alternative is OpenTelemetry logging, meaning Cowork's OpenTelemetry logging and Claude Code monitoring, which stream per-event telemetry to a collector you operate. That route is able to capture prompts and responses as well, so it isn't ruled out technically. Even so, when the goal is retrieving the content of Cowork and Claude Code sessions, Anthropic's recommendation is the Compliance API.